For a plumbing contractor's invoice-chasing agent, the developer is writing a helper, `start_capped_job(kind, cents)`. She added the `kind` argument because she assumed there would be several sorts of spending rule to choose among.

The argument can go. In Claude Managed Agents (beta), the `type` of a session budget (`Type` in C# and Go) is always `limit`. A budget is a hard ceiling on the session's cost at public list rates, attached when the session is created. This Python call caps one job at $1.25, which is 125 cents:

```python
session = client.beta.sessions.create(
    agent=agent.id,
    environment_id=environment.id,
    budget={
        "type": "limit",
        "max_list_cost": {"amount": "125", "currency": "USD"},
    },
)
```

Since `USD` is currently the only supported currency, the cents string is the one value her helper has to vary. Most samples of this kind need changes on Amazon Bedrock.